`too_many_listed_tag_values` is a project tag error in the Claude API's beta, returned with HTTP status 400. It says that the tag key already has the maximum number of active values on its list. The remedy is to archive values first, which is done in claude.ai's settings.

```
error_code: "too_many_listed_tag_values"
details: BetaTooManyListedTagValuesErrorDetails
```